**Q: Coming from AWS, I expected to give a region and an account number. What identifies my environment when the Anthropic Terraform provider targets Google Cloud?**

A project and a workspace identify it. For Claude Models on Google Cloud (Anthropic managed), the provider block has three required arguments: `platform`, `google_cloud_project` and `workspace_id`.

```hcl
provider "anthropic" {
  platform             = "google_cloud"
  google_cloud_project = "my-project-id"
  workspace_id         = "wrkspc_01AbCdEf23GhIj"
}
```

The platform value is spelled `google_cloud`, with an underscore. Put your own project ID in `google_cloud_project`. Don't omit `workspace_id`: all three arguments must be present, and that holds even when the workspace you intend to use is the Default Workspace.